**One shared request builder, two behaviors**

Imagine a helper that builds Claude API requests for several models and never sets any thinking option. On Opus 4.7 and Opus 4.8, such a request meant no thinking at all. Pointed at Claude Opus 5, Claude Opus 5.5, Claude Opus 5.6 or Claude Sonnet 5.6, the identical request does think. For those four models, an absent `thinking` parameter has the same effect as sending this value explicitly:

```typescript
thinking: { type: "adaptive" },
```